**Q: How do I limit how many turns an agent takes? TypeScript Agent SDK.**

Use `maxTurns` in the `Options` object you pass to `query()`. It takes a number and sets the maximum number of agentic turns for that call. Its default is `undefined`, so you supply a value when you want to choose the cap.

```typescript
import { query } from "@anthropic-ai/claude-agent-sdk";

for await (const message of query({
  prompt: "Summarize this repository",
  options: { maxTurns: 10 },
})) {
  console.log(message);
}
```

`maxTurns` counts turns, not dollars. If cost is your real concern, the matching option is `maxBudgetUsd`, which stops the query when the client-side cost estimate reaches a USD value. That estimate can pass the value, so leave headroom when you set it.